**Out-of-seats error after fixing the SCIM mapping**

New logins to a Claude organization can fail with an out-of-seats error even though the Microsoft Entra ID attribute mapping is now right and the full sync has finished. On Enterprise plans and Console organizations with SCIM provisioning, that happens when leftover accounts created with incorrect emails are holding every contracted seat. These unusable wrong-email seats are called ghost accounts. Claude's Support team deprovisions them on request, and once they are gone the affected people might have to be invited or provisioned again under their corrected addresses.